# Spot the difference: two access events side by side

These excerpts come from two `anthropic_access` activities, the Access Transparency records that the Compliance API Activity Feed holds for human views of covered content by Anthropic personnel.

```json
{
  "actor": { "type": "anthropic_actor", "email_address": null },
  "resource_details": { "type": "message", "id": "msg_1234ABCD" },
  "accessor_department": "Safeguards",
  "reason_code": "safety_review",
  "transparency_log_leaf_index": 0
}
```

```json
{
  "actor": { "type": "anthropic_actor", "email_address": null },
  "resource_details": { "type": "message", "id": null, "parent": null },
  "accessor_department": "Safeguards",
  "reason_code": "safety_review",
  "user_profile_id": "uprof_example"
}
```

**What matches.** The `actor` is identical and always will be, because the employee is never named. The team and purpose come from `accessor_department` and `reason_code`, and `accessed_at` (left out of these excerpts) supplies the time.

**The resource.** The first event identifies its message and omits `parent`. The second has a null `id` and a null `parent`. Both shapes are valid, as `parent` stays `null` or omitted until resources with parents are supported. `message` is the sole `type` at present, and others may follow.

**The log position.** An index of `0` is a real value: counting starts at zero, so the first event holds the first position in its organization's transparency log (beta), an append-only, signed record. The second event lacks the field because it has no leaf.

**The profile.** Only content created under a user profile brings a `user_profile_id`. A third conditional field, `workspace_uuid`, shows up only for access scoped to a workspace.